# Postmortem: a tidy transcript that kept missing the Claude API prompt cache

**System.** An invoice-matching agent runs a tool loop on Claude Fable 5.1 through the Claude API. After every batch of tool results, the harness inserted the line "List unmatched invoices before continuing."

**What went wrong.** To avoid repetition, the harness removed the previous copy of that line before each request. Prompt caching matches on the exact prefix of the prompt, so each removal rewrote the history and the cache missed from the removed line onward. Claude Fable 5.1 also invalidates every later thinking block after such an edit, as do Claude Fable 5.2, Mythos 5.1, Mythos 5.2, Opus 5.5, Opus 5.6, Sonnet 5.5, Sonnet 5.6 and Haiku 5.5.

**First fix.** The team adopted turn-scoped messages (beta `mid-conversation-system-clear-at-2026-08-21`, available on the models and platforms that support mid-conversation system messages):

```json
{"role": "system", "content": "List unmatched invoices before continuing.", "clear_at": "next_user_message"}
```

A new copy follows each `tool_result` message and old copies are never touched. Each one renders for a single turn, then stays in the prefix in a cleared state and costs no input tokens.

**Second fault.** The harness placed `cache_control` on whichever message came last, which was now the reminder. The API answered with a 400, because a `clear_at` message is not cache-eligible. The marker moved to the user turn just before the reminder.

**Follow-ups.**

- A deployment that runs without the beta puts the reminder in a `text` block after the `tool_result` blocks of the same user message, and keeps all earlier copies.
- A planned trial on Claude Sonnet 5.5 will not send a reminder in either form after every tool result, since Claude Sonnet 5.5 can ignore them.